**Giving parallel workers the orchestrator's effort level**

When a Claude API orchestrator splits a task into parallel pieces, each piece can run as an independent agent conversation at the same effort as the parent. Anthropic's Python orchestration-mode example, which uses `claude-opus-5-6`, works this way. A prompt queued through its `Workflow` tool starts a miniature agent loop equipped with the bash tool and a custom `report_findings` tool, and that loop passes the constant that the main loop also uses. The function that holds this nested loop is `run_subagent`.

```python
EFFORT = "xhigh"

# passed to client.messages.stream(...) inside run_subagent
output_config={"effort": EFFORT}
```